Projected full-year net profit, not profit so far this year, is the base for estimated tax in Anthropic's Small Business plugin. Year-to-date (YTD) profit is converted with `annualized net = YTD net ÷ months elapsed × 12`, and the two figures appear side by side with labels. Seasonal businesses are the exception, since Claude is instructed to ask rather than apply the straight-line projection to them. The rule opens the liability calculation in the tax-season-organizer skill.